A reviewer answering Safety Cases in Enterprise Frontier Safeguards (beta) both reads and writes the Amazon S3 Case bucket. Writing a response takes `kms:GenerateDataKey` on the bucket's key plus `s3:PutObject` on `review-responses/*`, in addition to read access. Read access, for any role, consists of `kms:Decrypt` on that key, `s3:GetObject` on the prefix in question and `s3:ListBucket` on the bucket. Outside `transcripts/flagged/`, the `transcripts/` path may contain requests unconnected to any Safety Case, so listing should be narrowed to the needed prefix through an `s3:prefix` condition.